The board chair tells Victor, a hospital operations manager, to put the conclusions up front. His long deck currently saves them for the end, and dragging slides around by hand would leave the agenda wrong and the sections running together.

Claude for PowerPoint can reorder and re-sequence slides on request. In the add-in, which is generally available on Pro, Max, Team, and Enterprise plans, Victor can work through three prompts. He starts with "Reorder slides to lead with recommendations first." Next comes "Add transition slides between each major section." He ends with "Create an agenda slide that reflects the current structure." The add-in is not recommended as a replacement for the user's judgment on narrative flow, so Victor should read the new sequence himself and decide whether the story holds.